**We've got a big release PR open and I'm itching to try the Claude Code Action on it. I was thinking I ought to trial it somewhere else first, and still read through whatever it writes. Overcautious?**

Both of those steps match what the FAQ for anthropics/claude-code-action recommends. It says to test in a separate branch before using the action on important pull requests, and to review Claude's changes carefully before merging them. Keep the action's branch behavior in mind as you plan the trial: on an open PR, Claude pushes directly to the existing PR branch, so any code that it implements lands on the branch of that release PR.